Each month, the staff development coordinator at an accounting practice prepares a short security refresher for colleagues. This time she would like quiz questions, learning material tied to one specific threat, and a general briefing, and the practice already uses a Defense.com portal.

The Defense.com Threat Analysis plugin for Claude, which connects Claude to a Defense.com portal, lists three training and awareness tools that fit those wishes by name: `generate_training_questions` for questions, `get_training_for_threat` for training on a given threat, and `get_security_awareness_brief` for a briefing. The plugin offers them besides its tools for interactive training sessions, which are `start_training_session`, `submit_training_answer`, `get_training_hint` and `get_training_session_status`. She finds the plugin in the Claude marketplace, where its listing has an "Add to Claude" option.